**Comparison: Who Does What in a Macaly Cloud Project**

Macaly Cloud is a plugin in the Claude marketplace that connects Claude to the hosting, databases and tools needed to build and run websites and web apps. Its listing describes three parties, each with a different role.

| Party | Role according to the listing |
|---|---|
| The user | Describes what they need |
| Claude | Can create the project, save its data in a database and publish it at a shareable URL |
| Macaly | Provides the cloud development environment, the database and the production hosting |

One task is absent from the user's row. With Macaly supplying the environment, database and hosting, the user can build and run the project without setting up servers of their own.

The plugin also comes with named tools. Seven of them concern files and media: `list_files`, `read_file`, `write_file`, `edit_file`, `upload_file`, `delete_file` and `list_media`. Writing, editing and uploading each have a separate tool, and media has a listing tool distinct from the one for files.

Six others deal with neither individual files nor publishing. Three have the word project in their names: `get_project`, `list_projects` and `run_project_command`. The remaining three in this group are `list_teams`, `get_messages` and `skill_info`.